RileyBot's Claude-powered platform removes three common learning barriers, according to Anthropic's case study: fear of asking questions, waiting for teacher assistance, and the need for personalized support. On the first, RileyBot architect Adam Webster said that kids are brave and will raise a hand, but if they still don't understand the answer, raising it again can feel incredibly daunting. "With RileyBot, you can ask again without judgment," he said, adding that eventually the student understands.